A positive `API_TIMEOUT_MS` caps Claude Code's waits for response headers on a streaming request: neither the first attempt nor the retry waits longer than one second less than that value. A positive value under 11 seconds turns the first-byte deadline off altogether. That deadline covers only the time before headers arrive. The byte-level watchdog starts once they do, so a response that later stops sending bytes is handled by the stalled-stream rules.